A contractor building a status page for a theater company asks for an admin key so that the page can show which service logins Claude has in Slack. The box-office manager entered the seating-system login by hand in claude.ai and assumes scripts can't touch it.

They can. Logins like this are credentials on a Claude Tag Bundle, and being added by a person gives them no protection from the Claude Tag API, which is in beta for Claude Enterprise organizations only. Any key with the `write:claude_tag` scope can update or delete them unless they're read-only, and a deletion can't be undone. Limit who holds such a key. The status page only reads, so an Enterprise Admin API key with the `read:claude_tag` scope is enough, and its list includes credentials that people added outside the API.